A translated Etsy listing can lose facts, carry tags longer than 20 characters, use wrong words or contain phrases that sound unnatural. When a seller pastes an existing translation or asks if it is good, the Translate Listings for Etsy plugin from the Claude marketplace has a skill that looks for those four faults. Its name is `review-translation`, and it works on translations that have already been made.